**A 404 when writing a Plugin's installation setting**

A 404 response to an installation-setting write in a Claude Enterprise organization can come from who owns the Plugin. Installation settings exist for Plugins owned by the organization, while a Plugin owned by a member uses shares in their place. Sending the ID of a member-owned Plugin to the Plugins API's Set Plugin Installation Setting endpoint therefore produces 404, so ownership is worth checking before the call.